The Astravue App for Claude includes tools whose names begin with `astravue_add_`. Four appear in the tool list on its Claude marketplace page:

```
astravue_add_dependency
astravue_add_project_member
astravue_add_tag_to_task
astravue_add_task_comment
```

As the names indicate, they add a dependency, add a member to a project, add a tag to a task, and add a comment on a task.